**Token refresh job is failing across the board**

*Overnight, `auth.claude.com` began rejecting refreshes for our Linked billing customers with `unauthorized_client`. These tokens were healthy yesterday and we deployed nothing. Where should I look?*

Open the app's **Client authentication** tab in the Claude Console and check the operator service account, the account that your back end bills customers as. Once it has been changed or archived, every refresh of a working token is refused with `unauthorized_client`.

Tokens that were already revoked or expired behave differently:

| What happened to the operator | Error for a revoked or expired token |
| --- | --- |
| Changed | `invalid_grant` |
| Archived | `invalid_grant` or `unauthorized_client` |

After an archive, then, `unauthorized_client` doesn't prove that a token was still working. This applies to the Linked billing beta.